**Q: Our organization already runs Claude with zero data retention. Will Opus 5.6 just work when we point at it?**

A: Don't assume so. Claude Opus 5.6 requires 30-day data retention unless your organization is eligible to use this model with zero data retention. On the Claude API, a request to `claude-opus-5-6` that doesn't meet the requirement returns a 400 error.

Since you use zero data retention, check Anthropic's model-specific data retention requirements before sending traffic, and confirm that your organization is eligible for Claude Opus 5.6 in particular. Organizations that reach the model through a cloud platform should make the same check first. Without that eligibility, 30-day retention is the condition for using the model.